**Finding out what triggered a compaction**

Claude Code compacts a conversation by summarizing it, and a gateway can learn why. A rejection by the API for excessive length is reported as `reactive`, and running `/compact` as `manual`. Nearing the auto-compact window is reported as `auto`, which also covers idle compaction in an interactive terminal session. Only the summarizing request itself is marked; a background summary written before a compaction is not. Provided gateway hint headers are being sent (v2.1.273 onward, with `CLAUDE_CODE_GATEWAY_HINT_HEADERS=1` unless connected directly to the Anthropic API), the trigger appears in `x-claude-code-compaction`.